Before a game studio's dialogue tool goes to its writers, engineering manager Hana wants a list of the limits that were set specifically for the prototype team's Anthropic workspace, as opposed to those it shares with the whole organization.

Her marker is `items.limits.source.workspace` in the `anthropic_workspace_rate_limits` data source, part of the Anthropic Terraform provider, currently public beta software. The attribute is read-only and always `workspace`, and it means that an override is stored at the workspace level for that limiter. In that case the limit's `value` is the override itself.

The data source's default behavior suits her, because without `include_inherited` it lists only limiter types that have such an override:

```hcl
data "anthropic_workspace_rate_limits" "prototype" {
  workspace_id = var.workspace_id
}
```

Hana can compare each override with `org_limit`, the organization's value for the same limiter type, which is `null` when the organization has no limit configured for it.